Amara, a solutions architect, chose a Model Context Protocol (MCP) library because its checklist had a tick in every box. Months later, a bug report she filed is still unanswered, and she wonders how a complete-looking library could be so poorly looked after.

The MCP proposal SEP-1730, created on 2025-10-29, addressed this gap. It considered a feature-matrix-only approach, meaning a grid of SDKs against supported features, and rejected it. Feature matrices alone do not communicate maintenance commitment, quality standards or support expectations. The proposal's tiering system instead combines feature support with quality guarantees.

For her next selection, Amara can look at an SDK's tier alongside its feature list. Under the proposal, a Tier 1 SDK must pass all conformance tests and also acknowledge and triage issues within two business days. SEP-1730 is Final and preserved as a historical record; the current specification has the authoritative requirements.